# A pairing session on making Claude consistent across a Slack workspace

Mira and Tomas work at a Claude Enterprise organization, which gives them access to the beta Claude Tag API.

**Tomas:** Claude acts differently from one channel to the next. Must I fix each one in claude.ai?

**Mira:** No. Claude Tag settings, which cover whether Claude is on and things like its instructions and model, can be changed on channels and workspaces by API. Uniform behavior across a workspace is one reason to do it. The others are turning Claude on or off in one channel, approving channels before Claude answers, and keeping Slack configuration in a repository. Do you use Terraform?

**Tomas:** We don't.

**Mira:** Then call the API. If you did, you would manage Claude Tag with Terraform instead. What comes first?

**Tomas:** Claude shouldn't answer while a Slack guest is in a channel.

**Mira:** That's the guest policy `restrict`. Get the `slws_` ID from List Slack Workspaces. The change can end running sessions in channels that inherit the policy. In Python:

```python
import anthropic

client = anthropic.Anthropic()

client.beta.organization.claude_tag.slack_workspaces.update(
    "slws_011CZkZnWa7xPc3uJfZe5LgT",
    settings={"guest_policy": {"type": "restrict"}},
)
```

**Tomas:** One channel also has outdated instructions.

**Mira:** Those get added to the workspace's instructions. Clear them by sending `None`:

```python
channel = client.beta.organization.claude_tag.slack_channels.update(
    "slch_011CZkZmRt4vNq8sHbYw2KdX",
    settings={"instructions": None},
)

print(channel.settings.instructions)
```

**Tomas:** The response came back without instructions.

**Mira:** That's expected. Only the inherited instructions apply in that channel now.